**Q: Is Grafana Assistant a separate app that I'd have to switch over to?**

No, it lives inside Grafana. Anthropic's case study on Grafana Labs describes Grafana Assistant as a sidebar that operates directly within the Grafana interface and gives contextual help wherever the user is working. The assistant combines Claude's capabilities with two things specific to its setting: Grafana's own best practices and a deep understanding of observability workflows. Someone working in Grafana can therefore ask for help in natural language from the place where they already are.